An online course platform's help bot guards its first request to Claude against failure but not the second one, made after a tool looks up a learner's refund amount. When that follow-up fails, the chat breaks.

The Python `ChatBot` class in Anthropic's customer support agent guide puts the guard inside `generate_message`, so both calls share it:

```python
def generate_message(self, messages, max_tokens):
    try:
        return self.anthropic.messages.create(
            model="claude-opus-5-6",
            system=IDENTITY,  # identity prompt
            max_tokens=max_tokens,
            messages=messages,
            tools=TOOLS,  # tool definitions
        )
    except Exception as e:
        return {"error": str(e)}
```

`process_user_input`, the method handling each learner message, checks the initial response and the follow-up response alike, and returns an error string instead of a reply:

```python
if "error" in follow_up_response:
    return f"An error occurred: {follow_up_response['error']}"
```

This `try`/`except` wraps only the Anthropic SDK's `messages.create` call. The class still raises exceptions for an unexpected tool name or a response with no text block.